Planning to promise your customers zero data retention (ZDR) while you reach Claude through a cloud platform? Ask your account team whether you can offer it before going further. The general setup for attributing each customer's traffic also begins elsewhere for you than for organizations that call the Claude API directly: your starting point is the guidance titled "Use user profiles on a cloud platform".